Expiry of a Claude Files API file, set in the Anthropic PHP SDK with `expiresInSeconds` on `$client->files->upload()`, has a clear effect on messages: one that references the expired file fails. It should not be read as a guaranteed-deletion control. Anyone planning to depend on expiry for data handling should first read the File expiration section at `https://platform.claude.com/docs/en/build-with-claude/files.md`.